A channel or workspace ID stored from the Claude Tag API (beta, Claude Enterprise only) can later return `404`, because the resource was removed or received another ID. Look up the current one: find the workspace in your list of workspaces, or find the channel by Slack's own IDs. There is one caution. When listing workspaces fails too, the stored ID might still be valid, so keep it and resolve that error first.